**Q: We have no connectors set up at all, only exported files. My understanding is that data-consolidate in Claude for Manufacturing still runs. Correct?**

Correct. The data-consolidate skill requires no connector, and its compatibility line begins "Requires none." It can run on files alone, and the reverse also holds: it can run on connectors alone, with no files.

When connections do exist, the skill reads three things. One is the ERP, the enterprise resource planning system, which is Oracle NetSuite or Infor M3. Another is a connector for the CMMS, the computerized maintenance management system, where Limble is the worked example. The third is the Microsoft 365 export folder, where the plant's scheduled exports land.